A dog groomer's assistant has just handed over two photos for a post and asks at what point the design work can begin. In the worked example for the social-content-engine skill, from Anthropic's small-business plugin, sending the photos is not enough. Canva generation starts only after two conditions are met. Every image upload must have polled to success, meaning its status has been checked until it reports that it finished. Each upload's asset ID, the identifier for that image, must also be recorded.

The sample run shows the order with a before-and-after post for the HVAC company Okonkwo Mechanical. The template has two slots, Before_Image and After_Image, and the owner first supplies one photo. He then finds the before shot. The example states: "Both uploads poll to success, both asset IDs recorded, and only then does generation start."